Self-hosting a sandbox, or picking `unrestricted` networking for a cloud one, leaves `web_fetch` and `web_search` without any limit from the environment in Claude Managed Agents (beta). A developer who wants to keep those tools away from certain domains, or hold them to a chosen few, configures the tools themselves. The relevant settings are `allowed_domains` and `blocked_domains`, placed on each tool's entry in the agent toolset.